`claude_gen_file_...` is one of the two ID forms in a chat message's `generated_files` array in the Claude Compliance API, the other being `claude_file_...`. A file identified this way cannot be deleted on its own. Its content and metadata are still readable through the generated-file endpoints, `/v1/compliance/apps/chats/generated-files/*`, while the file endpoints at `/v1/compliance/apps/chats/files/*` reject the ID with a 400.